**Ghostwritten declarations and credibility**

When a declaration speaks in the declarant's voice but someone else wrote it, the best outcome is still a credibility problem. That concern carries over to US depositions, declarations and affidavits, even though they fall under different rules from PD 57AC, which requires England & Wales trial witness statements to be in the witness's own words. This is the position of the deposition-prep skill in the litigation-legal plugin of Anthropic's anthropics/claude-for-legal repository, which asks for the same discipline in both settings.